**Checking permission before recording raw Zoom data**

Before a Linux app subscribes to raw meeting data through the Zoom Meeting SDK, it confirms that it is allowed to record. The order shown in the Zoom plugin's Meeting SDK reference is check, start, subscribe. If the check fails, the app lacks host, co-host or recording permission and does not start. The object behind these steps is `IMeetingRecordingController`, fetched with `GetMeetingRecordingController()`; a result of `SDKERR_SUCCESS` from `CanStartRawRecording()` clears the way for `StartRawRecording()`.

```cpp
IMeetingRecordingController* recordCtrl = 
    m_pMeetingService->GetMeetingRecordingController();
SDKError canStart = recordCtrl->CanStartRawRecording();
if (canStart == SDKERR_SUCCESS) {
    recordCtrl->StartRawRecording();
    // Now subscribe to raw data
}
```